A trade journalist fact-checking an article wants to state how much more often a beauty company's data assistant gives correct answers than it used to. The Claude Platform case study on L'Oréal gives a clear baseline: 90% accuracy on conversational analytics applications with previous GenAI approaches. Conversational analytics here means employees asking data questions in natural language. The figure reached with Claude appears in two forms, as 99.9% in the summary list and as 99% in the outcome section, so a careful article reports both rather than picking one. The case study also said the improvement was building trust and confidence among employees to adopt the new capabilities at scale. The models that L'Oréal's Thomas Menard named for driving the system's sub-agents were Claude 3.7, then 4 and now 4.5 Sonnet.